The LSEG Financial Analytics Plugin, a partner-built plugin in Anthropic's anthropics/financial-services GitHub repository, is installed with this command:

```
claude plugins add LSEG
```

It has two requirements. The user needs access to the LSEG MCP Server with valid credentials, and also needs LSEG data entitlements for the relevant product offerings.